For a Python MCP server to carry its libraries inside an installable `.mcpb` package, the libraries are vendored, which means installed into a subdirectory of the project that ships with the code. The entry script puts that subdirectory at the front of `sys.path`. Using `server/vendor` as the folder, the commands are:

```bash
pip install -t server/vendor -r requirements.txt
npx @anthropic-ai/mcpb pack
```

These two lines make up the Python build pipeline of build-mcpb, a skill shipped in the mcp-server-dev plugin.